"Parallel tool calling: Cut the latency" is a lesson in the Claude Academy course "Tool use with the Messages API". As its title says, it presents parallel tool calling as a way to reduce latency. It is the first of two lessons in the group "Parallel and streamed tool calls", where a lesson on streaming tool calls follows it.